# Worked example: one session, two pods under cma-dispatcher

This example follows a CMA session served by `cma-dispatcher` (anthropics/anthropic-cli), which runs each session in a Kubernetes Agent Sandbox pod whose `worker` container does the work. The claim path, where a SandboxClaim represents the session, is in use.

1. Pod A has collected the session's work item and its worker runs. The dispatcher watches that container.
2. The worker exits. A restart and a terminated state both count as an exit after the handoff. The dispatcher asks the API about the session, which is neither ended nor gone, so it stamps `anthropic.com/last-active` on the claim and suspends the Sandbox. Pod A is deleted and the volume stays.
3. A new message reaches the session. The work id is the session id, and the API queues the item again because the worker has exited. The same id therefore arrives a second time and is handed off afresh, resuming the suspended Sandbox.
4. Pod A cannot receive this item, even if it still exists, since a pod that already collected an item is never given another. The item is left for the pod that follows the suspend.
5. The dispatcher waits for the Sandbox to be Ready and for a Running pod that is controlled by the Sandbox, named by the `agents.x-k8s.io/pod-name` annotation or after the Sandbox, not terminating, and created no earlier than the last resume. Pod B meets these tests, and the item is recorded under its UID.
6. Pod B's worker exits, and this time the API reports the session ended. The claim is deleted together with its Sandbox, pod and volume.